**We're on 0.9.0 of the AWS package for TypeScript and 1.0.0 came out just a day later. Surely that's only a version number bump and safe to take without review?**

Don't treat it that way: 1.0.0 was marked as containing a breaking change. Version 1.0.0 of the AWS SDK package in Anthropic's TypeScript SDK repository (`packages/aws-sdk` in `anthropic-sdk-typescript`) was released on 2026-10-21 and added support for the new API version 2026-10-21. That same item was listed both as the release's feature and as its breaking change. You are right about the timing, since 0.9.0 was dated 2026-10-20, but the move to 1.0.0 crosses a breaking release and deserves a review.